**For PyPI I proved ownership with a line in the README. Same trick for a Docker image in the MCP Registry?**

No, images use a different check. The MCP Registry, which is in preview, verifies ownership of a Docker/OCI image by looking for an annotation named `io.modelcontextprotocol.server.name`. Its value must match the server name in your `server.json`.

You can set it in the Dockerfile:

```dockerfile
LABEL io.modelcontextprotocol.server.name="io.github.username/kubernetes-manager-mcp"
```

That label pairs with a `server.json` containing `"name": "io.github.username/kubernetes-manager-mcp"` and a package with `"registryType": "oci"`. Each package type in the Registry has its own verification method, so the README string used for PyPI doesn't carry over to images.